**Context editing is listed as ZDR eligible, so that means it's HIPAA eligible too, doesn't it?**

No. The two statuses are separate, and they differ for this feature. Context editing on Claude Platform, meaning `/v1/messages` with `context_management`, is not HIPAA eligible. It is eligible for zero data retention (ZDR), where restrictions apply to Covered Models. Context editing is the beta feature, enabled by the `context-management-2025-06-27` header, that clears old tool results or earlier thinking blocks from a conversation before the prompt reaches Claude. Its ZDR eligibility doesn't carry over to HIPAA.